**Sorting and labeling brand content from Claude**

To arrange brand content, a Claude user has listed tools such as `frontify_create_folder`, `frontify_create_collection`, `frontify_add_collection_assets` and `frontify_create_project`. To attach information to assets, the listed tools include `frontify_add_asset_tags`, `frontify_add_asset_targets`, `frontify_add_custom_metadata` and `frontify_create_custom_metadata_property`. Both groups serve the sorting of files into folders or collections and the applying of metadata. They appear in the tool list of one plugin in the Claude marketplace on claude.com, the Frontify plugin.